**Q: `answers` in `/math-proof:siege` printed ERROR instead of its report. Safe to rerun?**

Yes. The `/math-proof:siege` skill in the math-proof plugin says that when the bookkeeping script's `answers` command prints an ERROR line instead of its usual report, it is safe to correct the command and run it again. The usual report is one status line per query plus a TOTAL line. The arguments go in a fixed order: the run directory first, then the stems of the wave's query files, such as `round2_q1`.

```
SCRIPT answers DIR round2_q1
```

`SCRIPT` stands for the bookkeeping script and `DIR` for the run directory's absolute path. Fix the arguments to match that shape and repeat the command.